# What a Cowork plugin is

A plugin in Cowork is a package that extends what Claude can do. One installation can bring in skills, MCP connectors, subagents, commands, or hooks, so several related capabilities arrive in a single step. Cowork plugins have three origins: the plugin marketplace, your organization, or a file that you upload yourself.

## The components

A Cowork plugin can hold any combination of these four kinds of component:

- **Skills** are reusable instructions that teach Claude a workflow.
- **Connectors** are MCP servers, and each one gives Claude access to an external service.
- **Agents** are specialized subagents to which Claude can delegate work.
- **Hooks** are scripts that run at defined points in a session.

Because any combination is allowed, one plugin might contain only skills while another pairs a connector with an agent and a hook.

## Where an installed plugin lives

Installing a plugin in Cowork saves it to your account. As a result, its skills and connectors are also available in chat and in Claude Code. Someone who installs a plugin in Cowork for the sake of its skill finds that skill in a chat conversation as well.

## Where plugins are found

Browsing, installing, and uploading all happen on the **Plugins** page. To reach it, open **Customize** in the Cowork sidebar and select **Plugins**. Selecting **Discover** lists the plugins that are available. A marketplace is a catalog that plugins are installed from, and the default one is Anthropic's official catalog. Other marketplaces can be added by URL.